At harvest time, a grain cooperative's tool for summarizing delivery slips handles far more work than usual, and calls to Claude begin running into rate limits, the caps on how much traffic the API accepts. The developer has added pauses between requests as a stopgap and wants to talk to someone. Since the tool reaches Claude through a Google Cloud project, a Google Cloud ticket seems like the natural move.

The cooperative uses Claude Models on Google Cloud (Anthropic managed), which is the Claude API run by Anthropic. For this offering, Anthropic Support handles Claude itself: models, API errors, and rate limits. The developer starts at https://support.claude.com/en/articles/9015913-how-to-get-support. An error returned by the API or a question about a particular Claude model would go the same way.

Google Cloud Support stays responsible for the cooperative's Google Cloud account, access, and billing.